**Annotated request: a hand-built token exchange body and what can follow it**

The Anthropic SDK normally builds the Workload Identity Federation request itself, but a client may send the JSON body to `POST /v1/oauth/token` directly. The endpoint takes an identity provider's JWT and returns a short-lived Anthropic token. This draft, with placeholder values, has two defects:

```json
{
  "grant_type": "urn:ietf:params:oauth:grant-type:jwt-bearer",
  "assertion": "<JWT>",
  "federation_rule_id": "fdrl_...",
  "workspace_id": "analytics"
}
```

The required `organization_id` field is absent, and `workspace_id` holds a plain name. Either defect yields `400 invalid_request_error` in the standard API error shape, as would a malformed `fdrl_` ID. The `workspace_id` value must be a well-formed `wrkspc_...` ID or the literal `default`, which is deprecated. When the value is wrong, the response message names the expected format.

Searching the Claude Console's authentication history for this attempt finds nothing. Anthropic rejects `400` requests before it confirms which organization owns the federation rule, so they leave no entry.

The repaired body:

```json
{
  "grant_type": "urn:ietf:params:oauth:grant-type:jwt-bearer",
  "assertion": "<JWT>",
  "federation_rule_id": "fdrl_...",
  "organization_id": "<organization UUID>",
  "workspace_id": "wrkspc_..."
}
```

Suppose this returns `401 authentication_error` and the history again shows no matching entry. Silence now carries a different meaning: Anthropic usually did not recognize the `federation_rule_id`.

Suppose instead that the exchange succeeds and a later Claude API request returns 403. The exchange worked, but the token's scope does not grant access to that endpoint, and the setting to review is `oauth_scope` on the federation rule.